**`cannot be handed to a teammate intact`. I want to keep my deny rule as it is. Workaround from inside the session?**

Switch the agent team to in-process teammates. The error occurs when Claude Code can't pass one of the lead's command-line deny rules unchanged to a split-pane teammate, whereas an in-process teammate runs under the lead's live deny rules.

1. Run `/config` in the lead session.
2. Set **Teammate mode** to `in-process`. If the row says `overridden` and already shows `in-process`, cycle through the values until you're back at it.
3. Ask Claude to start the teammate again.

Be aware that `/config` saves the choice to your user settings, so later sessions that take `teammateMode` from there also start teammates in-process.